Claude Code's system prompt recording is the default handling of the system prompt in a conversation. On the conversation's first request, Claude Code assembles the prompt a single time, applies whatever text was supplied through system prompt flags such as `--system-prompt` or `--append-system-prompt`, and stores the result in the session. Outside of cloud sessions, bare mode (`--bare` or `CLAUDE_CODE_SIMPLE=1`) is an exception, because recording there is off unless `--system-prompt-snapshot on` is passed.

```bash
claude --append-system-prompt "Always use TypeScript"
```

After this launch, the recorded prompt is the default prompt plus the TypeScript instruction.